**I honestly can't tell whether our legacy middleware rewrites earlier messages. Is there a way to find out before we adopt Claude Fable 5.2, short of reading all the code?**

There is a test for this. It's in the prefix check section of the Claude Fable 5.2 and Claude Mythos 5.2 migration guide, and it's intended for code that builds the `messages` array itself. The prefix check is the API's test of whether anything before a thinking block (the `system` prompt, the `tools`, or any earlier message) has changed since the model produced that block. On Claude Fable 5.2, a request that fails it gets a 400 error saying `The block is bound to a different conversation`, so run the test before you migrate.